Comparing programmatic tool calling with context editing on Claude Platform comes down to timing. Programmatic tool calling has Claude write a script that calls tools inside Anthropic's code execution sandbox, and the intermediate results of those calls never enter the conversation history. Context editing works later: it removes old `tool_result` blocks, the outputs of tool calls, that are already part of the history. The first prevents the results from taking up context, and the second clears them out after they have served their purpose.